A sales enablement lead at a staffing agency has spent two years teaching reps one way to qualify deals. He wants AI help for the team but worries that a generic assistant would ignore their stages and formats, and he has no time to design everything from nothing.

The Sales plugin for Claude gives him a starting point. It provides ready-made skills for six jobs: account research, call prep, call summaries, competitive intelligence, pipeline review, and forecasting. Anthropic describes these skills as configurable to a team's methodology, stages, and templates.

The approach has two steps. The team begins from the ready-made skills, then adds its own material: playbooks, plays, and its qualification framework. Anthropic's stated reason for building in the team's playbooks and frameworks is "so everyone does their best work."